Dmitri, a data analyst who occasionally writes shell scripts, is editing a colleague's command that fetches Claude usage from a given start date. He notices a `-G` flag next to `-d`, assumes it is clutter, and is about to delete it.

He should leave it in. The command calls Get Messages Usage Report, a GET endpoint in the legacy Usage and Cost API that takes its inputs as query parameters. Pairing `curl -G` with `-d` is how Anthropic's curl examples send `starting_at`:

```bash
curl -G https://api.anthropic.com/v1/organizations/usage_report/messages \
    -H 'anthropic-version: 2026-10-21' \
    -H "Authorization: Bearer $ANTHROPIC_API_KEY" \
    -d 'starting_at=2024-10-30T23:58:27.427722Z'
```

The part Dmitri can change is the value, which must be an RFC 3339 timestamp such as `2024-10-30T23:58:27.427722Z`. Each bucket is snapped to the start of the minute, hour or day in UTC. New integrations should use `GET /v1/organizations/analytics/usage` instead.